**Q: My Agent Skill has logic I want to reuse, and it depends on third-party libraries. I figured I need a dependency manifest plus an install step in the instructions. Right?**

You can skip both. When an Agent Skill needs reusable logic, bundle a self-contained script in `scripts/`, meaning a script that declares its own dependencies inline. The agent then runs it with a single command, with no separate manifest file or install step.

Several languages support this. Python uses PEP 723 inline script metadata, Deno uses `npm:` and `jsr:` import specifiers, and Bun auto-installs missing packages at runtime when no `node_modules` directory is found. Each script needs only one command:

```bash
uv run scripts/extract.py
deno run scripts/extract.ts
bun run scripts/extract.ts
```